**Q: We design in Onshape. Presumably our admin has to approve its MCP server before Claude for Manufacturing can use it, and Claude can tell us the price?**

The plugin's `custom-connector` skill supports neither assumption. For Onshape's vendor-published MCP, the steps it gives are to opt in to Onshape Labs and Subscribe to the FeatureScript MCP Server app. No admin step is included, because none is documented. On price, Claude is told to state the cost as not public and unconfirmed. The steps are quoted word for word from the "Vendor-published MCP" table in `reference/known-systems.md`, and Claude may not add a step that the Onshape row lacks.